# Decision guide: retry, drop or stop in a Managed Agents TypeScript client

Anthropic's reference custom tool loop for Claude Managed Agents (beta, `@anthropic-ai/sdk` 1.19.0 or later) responds to a problem according to where it occurs. Statuses below belong to `Anthropic.APIError`, and a missing status counts as 500.

| Status | Sending an event | Connecting to the session |
|---|---|---|
| 5xx, 408, 409, 429, missing | Retry after 10 seconds | Retry after 1 second |
| 401, 403 | Throw | Throw |
| Any other status below 500 | Drop the event | Throw |

**Did a send fail?** Sends take the form `sessions.events.send(session.id, { events: [event] }, { signal })`, where `sessions` is the `beta.sessions` client. A refusal outside the retry and authentication groups is final. An archived session is one cause, and resending cannot help, so the loop logs the refusal and moves on.

**Did an open stream break?** Reconnect regardless of the error. Certain runtimes report a stream timeout with their own error type, which a filter on `Anthropic.APIError` would miss. Close the old stream with `stream.controller.abort()` and pause for 1 second first.

**Did a subagent's call go quiet without a result?** This case raises no error. If the server closed the call, the session stream may carry nothing except the status of the subagent's thread. Decide by that status:

- On `session.thread_status_terminated`, forget every call whose `session_thread_id` matches.
- On `session.thread_status_idle` with a `stop_reason.type` other than `requires_action`, forget them too.
- On `session.thread_status_idle` with `requires_action`, keep them.

**Did the custom tool itself throw?** Report it to the session as a `user.custom_tool_result` with `is_error: true` and text beginning `Tool failed:`.